# Code review: summarizing custom tool results from Managed Agents events

This Python function was submitted to summarize events fetched from the Claude API's beta List Events endpoint for Managed Agents sessions. `events` is the response's `data` array, parsed into dictionaries.

```python
def summarize(events):
    rows = []
    for e in events:
        if e["type"] == "user.custom_tool_result":
            rows.append((e["tool_use_id"], e["session_thread_id"],
                         e["is_error"], len(e["content"])))
    return rows
```

**Wrong id field.** A `user.custom_tool_result` event, which the client sends to deliver a custom tool's output, points to its `agent.custom_tool_use` event through `custom_tool_use_id`. The name `tool_use_id` belongs to `user.tool_confirmation`, where it identifies the `agent.tool_use`, `agent.mcp_tool_use` or `agent.custom_tool_use` event with `evaluated_permission` `ask` that is being answered.

**Thread id read unconditionally.** The server sets `session_thread_id` to the subagent thread that received the result and omits it for the primary thread. Tool confirmations behave identically.

**Optional fields treated as required.** `is_error` is an optional boolean that may be null, and `content` is optional too.

**Content counted without regard to kind.** The array may mix text blocks, image blocks (base64 data or URL), document blocks (base64 data, text or URL) and search result blocks. A `search_result` block has a `source` URL, a `title`, a `content` array of `text` blocks and a `citations` object with an `enabled` boolean.

```python
def summarize(events):
    rows = []
    for e in events:
        if e["type"] != "user.custom_tool_result":
            continue
        blocks = e.get("content") or []
        sources = [b["source"] for b in blocks
                   if b.get("type") == "search_result"]
        rows.append((e["custom_tool_use_id"],
                     e.get("session_thread_id") or "primary",
                     bool(e.get("is_error")), len(blocks), sources))
    return rows
```

The author also proposed finding these ids in `stop_reason.event_ids` on `session.status_idle` events. That list can contain them, for results and confirmations alike, but the idle event can come much later or never, so the summary would have gaps.